For two days, a developer of a library-catalog assistant has been waiting for Anthropic to send an encryption key for the bucket that will hold the workspace's data. No key is coming. In customer-owned storage, part of Enterprise Frontier Safeguards (EFS, in beta), the customer makes both pieces in its own cloud account: the bucket, and the encryption key whose job is to encrypt that bucket. The rule is identical for Amazon S3 and Google Cloud Storage. The developer's next steps are to create the bucket and key, then the access pieces: roles on Amazon S3, or custom roles and grants to Anthropic's accounts on Google Cloud Storage. The cloud provider bills key operations along with storage, reads, writes, and any applicable network transfer.